**Q: Our QA analyst has to inspect batch output and stored files, but shouldn't be able to call the model or change anything. Does a role like that exist?**

Yes. In Claude Models on Google Cloud (Anthropic managed), that role is `roles/claude.viewer`, displayed as Claude Viewer. It contains every `get` and `list` permission on workspace resources, and those are the read-only permissions. Your analyst can download files through `files.get` and read message batch results through `messageBatches.get`, so the role exposes real data and not only names and metadata. Sending a message needs `messages.create` and counting tokens needs `messages.countTokens`. Claude Viewer has neither, so attempts at those two calls end in an HTTP 403 error from Google Cloud.